# Forum thread: the reader agent cannot open links from the scout agent

**Question.** I run a multiagent session on Claude Managed Agents (beta). One agent gathers links and passes them to a second agent, which calls `web_fetch`. Some links open and others do not. What separates them?

**Answer.** Check how each link first reached the gathering agent. `web_fetch` opens a URL from another agent only if it arrived there through an accepted source:

| How the first agent got the URL | Accepted |
| --- | --- |
| User message text, relayed end-user text included | Yes |
| `user.define_outcome` description | Yes |
| Address of a web search result | Yes |
| Earlier `web_fetch` page, not a PDF, full URL shown | Yes |
| Result of a direct custom tool call | Yes, unless `is_error: true` |
| MCP tool result, or `bash` and other sandbox output | No |
| System prompt or agent configuration, including `allowed_domains` | No |
| Claude's own output, or a file attached to a user message | No |

A direct custom tool result is accepted even if Claude wrote its text, as happens when the tool repeats its input. Links shown as words instead of a URL cannot always be opened, while a missing `https://` does not prevent a URL from counting.

**Follow-up.** My session uses async tools. Does the custom tool row still apply?

**Answer.** Not directly, because with async tools Claude calls custom tools from scripts. A URL in such a result needs two steps first: Claude reads that the script has ended, and then writes the whole URL in a message or a later script. After that it can count, unless the result is marked `is_error: true`, and this holds even when the tool merely repeats input that a script built. If you already know a URL the agent needs and it has not appeared, send it in a user message.